**Q: A coworker told me a summary like "line 1 is C2" doesn't count as the intake form in customer-inquiry-intake. True?**

Yes, your coworker has it right. The customer-inquiry-intake skill in the Claude for Manufacturing plugin has Claude print the form itself after the summary, not in place of it. It appears as a field table with field, value, source and reading basis, not as a YAML block. Real field names are used, such as `geometry_path: C2` (C2 being the drawing path), and each tolerance shows its `reading_basis` and `source_ref`. The skill's reason is that `quote-build` and the estimator check the fields, and "a field nobody printed is a field nobody checked."